The `conversation_id` is a value returned by the MCP tool that starts Westlaw Deep Research in the CoCounsel Legal plugin:

```
legal_research_start_deep_research(query, jurisdictions)
```

The `cocounsel-legal:deep-research` skill tells Claude to save this `conversation_id` for subsequent calls, and the next step is to call check_deep_research_status with it. Before that first status check, Claude is to wait about 10 seconds, because the server is still setting up.